**`message_delta`: the streaming event that carries `stop_reason`**

`message_delta` is the one event in a streamed Claude Messages API response that supplies the stop reason. The field `stop_reason` records why Claude stopped generating, with values such as `end_turn`, `max_tokens` or `tool_use`. The initial `message_start` event also contains the field, but its value there is `null`. Every other event in the stream omits `stop_reason`, so a streaming handler reads it from `message_delta` and nowhere else.